Before connecting a plugin marketplace, a Claude Enterprise organization can have its content checked programmatically. The Plugins API provides two calls for this advance check. One is `POST /v1/organizations/plugin_marketplaces/validate_repository`, and the other is `POST /v1/organizations/plugin_marketplaces/validate_archive`. They belong to the plugin marketplaces resource, alongside the endpoints that find and look up marketplaces.